**Routing Access Transparency records per customer on an EFS platform: what's the lookup order?**

When you provide Enterprise Frontier Safeguards (EFS) to customers, Access Transparency records land in your own Compliance API Activity Feed, and your customers don't get them directly. Attribute each record in this order:

1. If the record has `user_profile_id`, that value identifies the customer's user profile.
2. If `user_profile_id` is missing, take `resource_details.id`, which is a message ID, and match it against the log of message IDs that your platform keeps.
3. If both fields are missing, the record doesn't name a customer.

On Claude Platform, expect no record at all for safety data in a bucket, which includes your customers' Sealed Safety Data.